**Design note: pinning a Claude Platform workspace to one user profile**

*Background.* A user profile is a record that stands for one of our end customers. It has an opaque `uprof_` ID, and sending that ID in the `anthropic-user-profile-id` header lets Anthropic tell that customer's API traffic apart from everyone else's. We can also attach a profile to a workspace.

*Mechanism.* The attachment is made by setting `user_profile_id` in Create Workspace or Update Workspace. From then on, all inference through the workspace has to carry the attached profile's ID. A request with another profile's ID is rejected, and so is a request with no ID.

*Effect on batches.* Ordinarily, creating a message batch validates only the format of the ID. A well-formed ID that would fail the remaining validation still yields a batch, and every request in it ends as an `errored` result containing an `invalid_request_error`. A workspace with an attached profile is the exception to this format-only rule.

*Cost of the decision.* An attached profile can't be deleted until its workspace is archived, and archiving is permanent. We should attach a profile only when we accept that removing it later ends the workspace too.

*Who can manage the profile.* The credential that creates or manages user profiles must meet a role requirement:

| Credential owner | Accepted roles | Where the role is held |
|---|---|---|
| Person | developer, admin, owner, primary owner | Organization |
| Service account | developer, admin | Organization or workspace |

*Proposal.* Attach a profile only to workspaces that serve exactly one customer, since a workspace shared by several customers would reject traffic for all but the attached one. Run profile management under a service account with the developer role.